**Hitting a Claude API budget without lowering product intelligence**

A team that must reduce Claude API spend while protecting quality can start with savings that leave the model untouched. Reuse tokens across turns with prompt caching, defer non-interactive work to the Batch API, manage how many tokens go in and come out, and keep multi-turn context in the agent loop from compounding. These are free wins because the intelligence ceiling, set by the model in use, stays where it was. The lever to reach for only after all of them is model selection.